If users of Claude Desktop on third-party (3P) can attach as a workspace folder any folder that their operating system lets them access, yet the Claude tab turns away `~/.ssh` or the app's own data folder, no folder allowlist is in effect. Those two locations are examples of protected folders, which the Claude tab refuses even without an allowlist. Attaching based on OS-level access is also how standard Claude Desktop works, and on 3P it applies when `allowedWorkspaceFolders` is unset in the managed configuration.